**The three configuration values for Claude Models on Google Cloud (Anthropic managed)**

Claude Models on Google Cloud (Anthropic managed) is the Anthropic-operated Claude API reached through a Google Cloud project. Its SDK clients, which are in beta, take three values: a Google Cloud project ID, an Anthropic workspace ID and a location. The client assembles the endpoint URL from them, so SDK code should never contain a hand-written endpoint.

```bash
export ANTHROPIC_GOOGLE_CLOUD_PROJECT="my-project"
export ANTHROPIC_GOOGLE_CLOUD_WORKSPACE_ID="wrkspc_..."
# location defaults to global
```

```python
from anthropic import AnthropicGoogleCloud

client = AnthropicGoogleCloud()
```